**Q: I want Claude Managed Agents to check its own work and keep going until my SKU export is right. Is there a feature for that?**

There is: start the session with an outcome. An outcome carries a rubric, and the harness grades the work against that rubric and iterates. It is the default kickoff whenever a job yields one checkable deliverable, such as an artifact, a report, a PR or a dataset, so your export qualifies.

The rubric needs explicit criteria that can each be graded independently. "A CSV with a numeric `price` column per SKU" is gradeable, while "a good report" is not. Having no rubric yet is no reason to skip the outcome. Draft a starter version from your job description and tune it from there.